A live-captioning helper for stage shows would rather fail at once than wait, while the same company's nightly archive job would rather keep trying. Both use Claude SDK clients, in different languages, and both currently make three attempts when a request keeps failing in a retryable way.

Three is the default: the original request plus up to two retries. The retry count is a setting on the client, and its spelling depends on the SDK:

| SDK | Setting |
| --- | --- |
| Python | `max_retries` |
| TypeScript, PHP | `maxRetries` |
| Java | `.maxRetries()` |
| C# | `MaxRetries` |
| Go | `option.WithMaxRetries()` |
| Rust | `.max_retries()` |

The value counts retries, so the total number of attempts is one higher. The captioning helper sets it to `0`, which turns retries off and leaves a single attempt. The archive job sets a higher number, such as `5`, on its own client.